Step 4 of the corporate-legal `/written-consent` skill in Anthropic's claude-for-legal repository covers state consent rules. Claude is told to look up the state of incorporation in `~/.claude/plugins/config/claude-for-legal/corporate-legal/CLAUDE.md` and to research that state's written-consent requirements before drafting. The questions include whether a board consent requires unanimity or a lower threshold is permitted, whether notice to non-signatory directors is required and on what timing, whether and when non-signatory stockholders get notice in the case of stockholder consents, and which signature forms are valid among wet ink, electronic and counterparts.